Before asking Claude to resend a message between Claude Code sessions, look in the receiving session to see whether the first attempt arrived. This step applies when Claude Code leaves delivery uncertain, which it reports in two ways. An unconfirmed send that could still reach the recipient shows `Not confirmed: <name> may still get it`. A send that ran out of time midway, and likely never arrived, shows `Timed out partway: <name> probably didn't get it`. The placeholder `<name>` stands for the recipient.